One line on Sofia's quote for a valve manufacturer has no estimate derived from the part's design, though the other lines do. She is the estimator, and she wants to know whether that line can still be priced and what the reviewer will be told.

In the quote-build skill of the Claude for Manufacturing plugin, machine hours come from a ladder of current routing, closed-job actuals, the confirmed design (rung 3) and first principles (rung 4). A line with no geometry estimate has no rung 3. The skill tells Claude to say that the design step did not run and why. The ladder then runs on whatever exists for that line. In Chain 1, the RFQ-to-quote chain, this happens after Gate 3, where the estimator confirms the design, tolerance reading and operation list.